Because a prospect list is something an owner works through, not prose to read, a "best for skill" setting yields the visual HTML artifact. More generally, the format of the deliverable is decided by the owner's saved `Output preference`, found in the `## Business context` block, and a markdown file is never the default. The rule originates in the shared style guide at `../../shared/artifact-style.md` and is applied by grow-pipeline, a skill in Anthropic's small-business plugin.